**Q: Just checking my understanding: the memo I got from ip-legal's `/invention-intake` isn't an opinion on whether my idea can be patented, right?**

That's correct, and for non-lawyers the memo says so in its closing notice. The `/invention-intake` skill in the ip-legal plugin of Anthropic's claude-for-legal repository has Claude end the memo for a non-lawyer user with wording that begins: "This is a screening tool for your disclosure, not a patentability opinion. The decision about whether to file — and how — belongs to a registered patent attorney or agent." The memo screens your invention disclosure, while both questions, whether to file a patent and how to file it, are left to a registered patent attorney or agent.